`installation_preference` holds one of four values in the Claude Enterprise Plugins API: `required`, `auto_install`, `available` or `not_available`. It is mandatory, and no other field goes in the body of `POST /v1/organizations/plugins/{plugin_id}/installation_settings/{target}`, which needs the `write:plugins` scope and applies to organization-owned plugins.

```json
{ "installation_preference": "required" }
```

The request creates the target's setting or changes the one it has, then returns the setting. Sending the value that the target already holds changes nothing.